**Q: If a coworker replies in my Slack thread and asks Claude for something, whose access does that run on?**

It runs on the channel's access. In Claude Tag (Claude in Slack), a thread can hold a task that uses your personal connectors, the tools you added to your own claude.ai account, like email or a calendar. When someone else makes a request to Claude in that same thread, Claude handles it with the access an admin applied to the channel, such as the Claude Tag connectors the admin attached. Everyone who asks in the channel gets that same access. The coworker's request doesn't run with your personal connectors just because it was posted under your task.